# From a vague request to a cited answer: search, fetch and the event stream

Web search and web fetch play complementary parts in the Claude Messages API. Search discovers pages. Fetch retrieves the full content of a page or PDF, and only from URLs that have already appeared in the conversation context. Earlier search results count as such an appearance by default.

Consider `claude-opus-5-6` with both tools enabled. A user writes, "read the README from the anthropics/anthropic-sdk-python repository," and supplies no link. The model uses search to locate the document and then fetches what it found. A broader prompt, such as a request to find recent quantum computing articles and analyze the most relevant one, adds a selection step. The model searches for relevant articles, chooses the most promising results, retrieves their full content through web fetch, and produces a detailed, cited analysis. Citations are enabled on the fetch tool with `"citations": {"enabled": true}`.

With streaming turned on, a client can watch the fetch stage happen, because fetch events are part of the stream. They arrive in this order:

1. A `content_block_start` event opens a `server_tool_use` block whose `name` is `web_fetch` and whose `id` looks like `srvtoolu_xyz789`.
2. `content_block_delta` events carry a delta of type `input_json_delta`, with the URL inside `partial_json`.
3. The stream pauses while the content is retrieved.
4. Another `content_block_start` event delivers a `web_fetch_tool_result` block, linked to the call by `tool_use_id`.
5. The model's response resumes.

The result block wraps a `web_fetch_result`, which contains the fetched `url` and a `document` holding the content.